Claude Sonnet 5.5 is, in Anthropic's words, "a clear upgrade over Sonnet 5." Anthropic backs this with two figures: the newer model generates output more than 30% faster, and it costs up to 30% less for most work. The per-token price stays the same as Sonnet 5's, at $2 / $10 per million tokens. The cost figure is an upper bound, and Anthropic claims it for most work rather than all work.